Some findings are ones a lawyer needs to see "in the first three seconds." A public disclosure in the US within the last year qualifies, as does any public disclosure when foreign rights are in scope. In those cases the memo's bottom line is followed directly by the warning "Time-sensitive — US bar runs [date], foreign rights already at risk." Anthropic's invention-intake skill, part of the ip-legal plugin in the claude-for-legal repository, instructs Claude to put this flag at the top of its invention screen memo.